A run's last activity is the point from which its retention period is measured, and once that period is over, the run, its transcripts and its workspace files are all removed permanently. Each run has its own count, starting from its own most recent activity. Anthropic set out this behavior on December 8, 2026, for the Claude Cowork scheduled task runs that custom data retention covers on Enterprise plans, which is most of them.